**Q: I'm new to Claude Managed Agents. If one of my deployments is paused, can Terraform tell me why? And am I right that the field is empty when the deployment is running normally?**

A: Yes on both counts. A deployment is a configured instance of an agent, and the Anthropic Terraform provider's `anthropic_beta_deployment` data source exposes a read-only `paused_reason` attribute that says why it is paused. The attribute has two nested variants, `error` and `manual`. It is non-null exactly when the deployment's `status` is `paused`, and null otherwise.

```hcl
data "anthropic_beta_deployment" "example" {
  deployment_id = var.deployment_id
}

output "paused_reason" {
  value = data.anthropic_beta_deployment.example.paused_reason
}
```

For a deployment whose `status` is `active`, `paused_reason` is null.